Replies to requests, notifications about work still in flight, and subscription notifications all reach a Model Context Protocol (MCP) stdio client through the same stream, since no request gets a stream of its own. The client matches a reply to its request by the JSON-RPC `id`. Examples of in-flight notifications are `notifications/progress` and `notifications/message`, while the subscription kind belongs to an active `subscriptions/listen` request. In specification version 2026-07-28, that shared stream is the server's `stdout`.